**Zoom Whiteboard MCP advertised scopes**

Zoom Whiteboard MCP, Zoom's MCP (Model Context Protocol) server for whiteboards, has protected-resource metadata that advertised the scopes, or named permissions, it supports. According to the reference in the Zoom plugin, a partner-built Claude plugin in Anthropic's knowledge-work-plugins repository, that metadata advertised three:

```
whiteboard:write:whiteboard
whiteboard:read:list_whiteboards
whiteboard:read:whiteboard
```

The plugin lists them under the heading "Supported Scope Families Advertised by Whiteboard MCP".